Because the rest of its stack already lives in one cloud account, a karaoke-app team routes its lyric-explanation feature through Amazon Bedrock. Later, a developer reads that Anthropic can report when its employees view customer content and goes looking for those reports for the Bedrock traffic.

The reporting feature is Access Transparency, which writes `anthropic_access` activities to the Compliance API Activity Feed for eligible customers. It does not cover partner-operated platforms, and two are named as such: Amazon Bedrock and Claude Models on Google Cloud (Google managed). For traffic on either one, the developer should turn to that platform's own transparency controls.

Similar names can mislead here. Claude Platform on AWS and Claude Models on Google Cloud (Anthropic managed) are separate offerings on which Access Transparency can turn on, so the team should confirm exactly which offering carries its requests.